Dana, who trains new staff at a nonprofit, is writing a short how-to on clearing out finished grant-writing workspaces in Claude. One colleague removes them from the overview list, another from inside the workspace, and she wonders which is correct.

Both are. A classic Claude project can be deleted from two places: the "Projects" page or the project's own page. On the "Projects" page, the three dots ("..." button) sit in the upper right corner of the project. Inside the project, they sit next to the pin. Either way, the user selects "Delete" from that menu and must confirm by clicking "Yes, delete" in a pop-up. Dana's how-to should add that deletion is permanent for the project's chats, files and instructions, and that archived projects must be unarchived before they can be deleted.